**Q: Total beginner here. When an MCP client and an MCP server talk to each other, what are they actually sending back and forth? Is it some binary format?**

It is not binary. In the Model Context Protocol (MCP), every exchange between a client and a server is a JSON message. There is no single generic message that does everything. Each message type has a particular job: one type calls a tool, another lists the resources that are available, and others send notifications about system events. When you picture an MCP connection, picture a series of typed JSON messages, with the type telling the receiver what the message is for.